**Q: I've set the cross-origin headers for my Zoom Meeting SDK web page. I think I can confirm they worked by looking at `window.crossOriginIsolated` in the browser. Is that a valid check?**

It is. The zoom-meeting-sdk-web skill in the partner-built Zoom plugin gives `window.crossOriginIsolated` as one of two ways to verify SharedArrayBuffer, which the Zoom Meeting SDK for Web relies on for HD features. The other way tests whether `typeof SharedArrayBuffer === 'function'`:

```javascript
if (typeof SharedArrayBuffer === 'function') {
  console.log('SharedArrayBuffer enabled!');
} else {
  console.warn('HD features will be limited');
}

// Or check cross-origin isolation
console.log('Cross-origin isolated:', window.crossOriginIsolated);
```

When the `typeof` test comes out false, HD features will be limited, which is what the warning in the `else` branch reports.